**`SELF_HOSTED_RUNNER_BG_RESULT_GRACE_MS`**

`SELF_HOSTED_RUNNER_BG_RESULT_GRACE_MS` limits how long a Claude Code self-hosted runner retiring under `--retire-at` waits for a follow-up turn to start. It matters when a session's background tasks have finished but the turn that reads their results hasn't run yet; the runner keeps the session until that turn finishes. Background tasks that a finished turn left running are handled separately: the runner waits up to 60 seconds and then releases the session even if they're still going. Self-hosted environments are in public beta on Team and Enterprise plans.